**A 7-day Code tab limit that keeps transcripts for 30 days**

Two thresholds must both be passed before Claude Code removes a transcript from Claude Desktop's Code tab. The file's modification time has to be older than the general period in `cleanupPeriodDays` (default 30) and older than the Code tab limit in `desktopSessionCleanupPeriodDays`. That is why a Code tab limit of `7` yields 30 days of retention under the default. Old sessions already listed in the Code tab may also linger after the limit first takes effect, for as long as whichever period is greater.